**Troubleshooting: destroy failures and a federation rule that isn't enough**

These entries apply to the Anthropic Terraform provider (`anthropics/anthropic`, in beta).

*`terraform destroy` fails on a resource.* Check `deletion_protection`, a setting that guards a resource against removal and is enabled by default. A protected resource can't be destroyed until protection has been turned off in a separate, earlier apply. Read the plan and confirm that the removal is intended before taking that step.

*An ordinary apply fails when it tries to replace a resource.* The same protection blocks replacement as well as destruction. Turn protection off in its own apply first, then apply the change.

*A resource was destroyed with no protection error.* Some resource types have no `deletion_protection` at all, so the default can't be assumed to cover everything. The deletion protection page in the Terraform provider docs and the Terraform Registry describe individual types.

*All versions of a skill are gone.* Destroying an `anthropic_skill` deletes every one of its versions.

*API keys stopped working after a teardown.* Look for a destroyed `anthropic_workspace`. That action ends the workspace's API keys and archives the workspace for good.

*One configuration created a workspace and a federation rule for it, and the setup is incomplete.* The configuration that creates the rule must also add the rule's service account to the workspace through `anthropic_workspace_service_account`. A login is the alternative source of a credential for the new workspace: `ant auth login --profile <new name> --workspace-id <id>`.